A tea-subscription shop's Python worker reads its settings from a config file, and any blank entry becomes `None`. Since that refactor, the recommendation agent finds none of its saved customer flavor notes.

The blank entry was `memory_sync_interval`. For the `EnvironmentWorker` in Claude Managed Agents (beta) self-hosted sandboxes, `None` doesn't mean "use the default". Like `null` in TypeScript or a negative duration in Go, it disables memory support entirely. Memory stores, the persistent files attached to a session, are neither downloaded nor synced, and the session runs without them even though its system prompt still describes them. That setting suits only workers whose sessions never attach stores. Omitting the option gives the 15-second default.

Once memory support is back on, each work item for a session with stores must carry its per-session `secret`. Without one, the item fails instead of running memory-less.